Eligibility for HIPAA readiness on Claude in Microsoft Foundry rests on a short list of prerequisites. The customer needs a Business Associate Agreement (BAA) with Anthropic and the HIPAA configuration enabled on the Azure subscription. Deployments hosted on Azure add a third item, a BAA with Microsoft. With these in place, Foundry is an eligible service under the arrangement, which is intended for protected health information (PHI). Claude Code through Microsoft Foundry remains uncovered.